**The review-issue command in claude-cookbooks**

Anthropic's `anthropics/claude-cookbooks` GitHub repository contains a command file, `.claude/commands/review-issue.md`, whose description reads "Review and respond to a GitHub issue". The command receives one input, the issue number, through the placeholder `$ARGUMENTS`. Claude's job is to review that issue and help draft a response that follows the repository's community guidelines.

The file opens with frontmatter, a metadata block that names the tools allowed for the command:

```
---
allowed-tools: Bash(gh issue view:*), Bash(gh issue list:*), Bash(gh issue comment:*), Bash(gh issue edit:*), Bash(gh issue close:*), Read, Glob, Grep, AskUserQuestion
description: Review and respond to a GitHub issue
---
```

Five of the entries are `gh issue` subcommands of the GitHub CLI, run through Bash. The other four are Read, Glob, Grep and AskUserQuestion.

The body sets out eight steps in order:

1. Gather issue context.
2. Classify the issue.
3. Check for related context.
4. Draft a response.
5. Suggest labels.
6. Present the review.
7. Get user approval.
8. Take action, if approved.

Steps 6 and 7 put a person between the draft and any change on GitHub. Claude first shows the user a review in six parts: Issue Summary, Classification, Validity Check, Suggested Response, Suggested Labels and Suggested Action. It then calls AskUserQuestion to ask whether to post the drafted response, whether to add the suggested labels, and whether to close the issue where closing is appropriate. Whatever happens in step 8 depends on the answers the user gives.